`systemPrompt` is the field of the generated JSON that holds the agent's system prompt in the plugin-dev AI-Assisted Agent Generation Template for Claude Code plugin agents. It opens with "You are...", then has a "## When to invoke" heading over prose bullets, each a bolded scenario name followed by a description, and continues with "Your Core Responsibilities":

```json
"systemPrompt": "You are...\n\n## When to invoke\n\n- **[Scenario A].** [Description]\n- **[Scenario B].** [Description]\n\n**Your Core Responsibilities:**..."
```